In an `sshHostCommands` entry, which defines a Claude Desktop SSH connection whose host is printed by a command, three fields shape how the connection looks and opens:

- `name` (required): the connection's name in the environment selector, up to 200 characters on one line.
- `sshIdentityFile` (optional): the path to your private key, such as `~/.ssh/id_ed25519`. Omit it to use your SSH configuration or SSH agent.
- `startDirectory` (optional): the default folder on the remote machine. It starts with `/` or `~/`, or is just `~`.